**`/regulatory-legal:reg-feed-watcher`**

`/regulatory-legal:reg-feed-watcher` is a skill in the regulatory-legal plugin of Anthropic's claude-for-legal repository. It checks regulatory feeds for what is new and returns a filtered digest of rulemaking, guidance and enforcement against the user's watchlist, the list of regulators the user follows. The plugin's cold-start-interview skill suggests it as the first thing to run, on the grounds that it shows immediately whether the feeds are calibrated to the materiality threshold, the filter that decides how urgently a development is reported.